A podcast-editing service syncs its agents and environments to the Claude API from GitHub Actions. One run created two resources and then failed. The later step that saves state was skipped, so the repository holds no record of those two resources.

The `ant` CLI command `ant apply` (version 1.30.0 or later) keeps that state in `claude-lock.json`, a lockfile listing the ID of the resource each file created. A partial apply still records what it created. The job should therefore commit the updated lockfile to the default branch at the end, even when the apply step failed partway. In GitHub Actions, `if: always()` makes the commit step run regardless:

```yaml
- name: Apply
  run: ant apply --yes .
- name: Commit the lockfile
  if: always()
  run: |
    git diff --quiet claude-lock.json && exit 0
    git config user.name "github-actions[bot]"
    git config user.email "github-actions[bot]@users.noreply.github.com"
    git commit -am "Update claude-lock.json [skip ci]"
    git pull --rebase
    git push
```